To cut down on prompts, Aiko, an administrator at a staffing agency, set `outlook_*` to `"allow"` for the bundled Microsoft 365 connector. Recruiters still get asked before Claude sends mail.

In Claude Desktop on third-party (3P) deployments, `"allow"` on a wildcard such as `outlook_*` in a built-in server's `toolPolicy` covers no write tool that asks by default. Switching to `"*"` goes further and covers those write tools, with exceptions: a small set of irreversible GitHub actions, such as merging a pull request, and the Microsoft 365 tools that send mail, post in Teams, or create or change an event. Sending mail is on that list, so neither pattern solves Aiko's problem. To have Claude use one of these tools without asking, she sets `"allow"` under the tool's exact name.